**A request cut off after five minutes without data**

Greta uses Claude Code through Google Cloud's Agent Platform. One request sat with no response at all, not even headers, and was aborted at the five-minute mark. She wants to know which timer can do that.

Claude Code's body idle timeout aborts a request when no bytes arrive for 5 minutes by default, and the wait for response headers counts toward that time. It runs on providers other than these three: the direct Anthropic API, Claude Platform on AWS, and Amazon Bedrock with `CLAUDE_ENABLE_BYTE_WATCHDOG_BEDROCK=1` set.

`API_FORCE_IDLE_TIMEOUT` changes that coverage. A value of `1` turns the timeout on for every provider, and `0` turns it off:

```bash
export API_FORCE_IDLE_TIMEOUT=0
```

The stream watchdogs run independently of it. To allow a longer pause, Greta must also raise or disable the event-level watchdog, whose default is 300 seconds.